For thorough pull request reviews, the Claude plugin marketplace on claude.com offers a suite that splits the work among six specialized agents. Together they cover a change from several directions, including its tests, its comments and the way it handles errors. That suite is published under the name PR Review Toolkit.